**Q: Do I need separate Claude add-ons for Docs, Sheets, and Slides? And how do I install one just for me?**

One install of Claude for Google Workspace covers all three apps, so there aren't three extensions to add. To install the beta for yourself:

1. Open the Claude listing in the Google Workspace Marketplace.
2. Click "Install," choose the Google account you use for Docs, Sheets, and Slides, and click "Continue."
3. Review the permissions and click "Allow."
4. Reload any files you already have open.

Claude then shows up under the Extensions menu in each app. You need a Pro, Max, Ultra, Team, or Enterprise plan, and self-install works only if your Workspace admin's Marketplace settings permit it.